**Lab handout: one turn with a Claude Managed Agents session, built in three stages**

*Setup.* This lab uses the Python SDK, where the session event methods sit under `client.beta.sessions.events`. The feature is in beta, with the header `managed-agents-2026-04-01`, on the Claude API, Amazon Bedrock, Claude Platform on AWS, and Claude Models on Google Cloud (Anthropic managed). You need a `client` and an existing `session`. The lab account runs Claude 4-series models, of which six are supported: claude-haiku-4-5-20251001, claude-sonnet-4-6, claude-opus-4-5-20251101, claude-opus-4-6, claude-opus-4-7 and claude-opus-4-8.

*Stage 1: listen.* Write the `with` line first. The stream gives real-time updates as the agent works, and it carries nothing that the session emitted before it opened.

*Stage 2: give the agent work.* Events named `user.*` start a session and steer it. Send a `user.message`, whose `content` is a list of blocks, from inside the `with` block. A send placed above that block creates a race condition, because early events can be emitted before the stream exists.

*Stage 3: print the reply.* Match on `event.type`, print the text blocks of each `agent.message`, and leave the loop at `session.status_idle`.

```python
with client.beta.sessions.events.stream(session.id) as stream:      # stage 1
    client.beta.sessions.events.send(                               # stage 2
        session.id,
        events=[
            {
                "type": "user.message",
                "content": [{"type": "text", "text": "Summarize the repo README"}],
            },
        ],
    )

    for event in stream:                                            # stage 3
        match event.type:
            case "agent.message":
                for block in event.content:
                    if block.type == "text":
                        print(block.text, end="")
            case "session.status_idle":
                break
```

*Check your work.* Confirm that `send` is indented under `with`, and that only blocks with `block.type == "text"` reach `print`.